`inferenceStreamIdleTimeoutSec` is a managed-configuration key in Claude Desktop on 3P (third-party), shown in the app as "Stream idle timeout". It sets how many extra seconds the app waits for model output when a streaming response is sending nothing but keep-alive pings. The key takes an integer between 300 and 1,800, and its default is 300. It has an effect only with the Gateway provider, and it has been available since version 1.44121.1.